# A conversation about letting history grow

Priya and Tomás maintain a long-running assistant on Claude Haiku 5.5 through the Messages API.

**Tomás:** We already cache prompts. Why add compaction at a token threshold? Summarizing the conversation is one more thing to pay for.

**Priya:** Anthropic measured that on October 21, 2026, with caching on. A 45-request session with no compaction cost $0.729 USD, which was the most expensive setting. Compacting at the default trigger of 150,000 tokens brought it to $0.272 USD.

**Tomás:** And lower triggers?

**Priya:** A session cost $0.082 USD at 90,000 tokens and $0.075 USD at 50,000, the lowest value allowed.

**Tomás:** Then we set the minimum.

**Priya:** It gains little over 90,000. Counting from the request after the first compaction through the last compaction, the cost per request was $0.00605 USD at the default, $0.00181 USD at 90,000, and $0.00166 USD at 50,000. Nearly all of the drop comes from the first step.

**Tomás:** How close is their setup to ours?

**Priya:** They used no tools, adaptive thinking, and the model's default effort, `medium`. Caching was the 5-minute cache, with a breakpoint on a 5,000-token system prompt plus automatic caching. Every user turn brought 10,000 tokens of filler, and assistant turns were a single word, except that a reply holding a compaction block was sent back whole.

**Tomás:** Were the numbers stable?

**Priya:** Each of the four settings ran three sessions, and their costs agreed to within 4%. The caveat is the filler. It kept the summaries short, between 184 and 640 output tokens, so we should run our own conversations at 90,000 and 50,000 before choosing.